The Claude Cookbook notebook "Retrieval-augmented generation using Pinecone" (February 2024, Python) builds its retrieval-augmented generation (RAG) pipeline in four steps:

1. Embed a dataset with Voyage AI's embedding model, turning each text into a vector.
2. Upload those embeddings to a Pinecone index.
3. Retrieve information from the vector database.
4. Use Claude to answer questions with the information from the database.

Voyage AI produces the vectors, Pinecone stores and returns them, and Claude writes the answers.